Re-uploading one employee handbook for every question is wasted effort when many API calls need the same document. Claude Platform avoids the repetition: the handbook is uploaded once, and every Messages API request that needs it names it by `file_id` inside a content block. The feature behind this pattern is the Files API. It comes with a platform restriction, because Amazon Bedrock and Google Vertex AI do not offer it.